**`error.details.error_code` is not guaranteed**

`error.details.error_code` identifies the cause of many message thread errors (beta, Claude Messages API), but some requests with `thread` receive a 400 that lacks it. A continue request without `previous_message_id` is one example:

```json
"thread": {"type": "continue"}
```

Another is a continue request that includes `system` or `tools`, which the thread already keeps from the create request. Error handlers should check that the code exists before branching on it.